**What fields can I group or filter by once I've loaded Claude Code Analytics API data into my warehouse?**

Every record from the Claude Code Analytics API (`/v1/organizations/usage_report/claude_code`) carries seven dimensions, the descriptive fields that say whose usage it is and where it came from:

- `date`: an RFC 3339 timestamp in UTC, such as `2025-09-08T00:00:00Z`
- `actor`: the user or API key behind the activity
- `organization_id`: your organization's UUID
- `customer_type`: the kind of customer account
- `terminal_type`: the terminal or environment used
- `subscription_type`: the subscription type reported with the usage, if any
- `is_remote`: whether the sessions were remote or local

Watch the date format when you define your columns. You request a day as plain YYYY-MM-DD in `starting_at`, but the `date` field in each record comes back as a full timestamp.